**Glossary: code execution types in the Anthropic C# SDK**

These entries cover the types behind two Claude API features, Agent Skills and programmatic tool calling. Both features are non-beta, so they are called through `client.Messages.*` with types from `Anthropic.Models.Messages`.

**`CodeExecutionTool20260521`.** The dated code execution tool class paired with Agent Skills.

**`CodeExecutionTool20260120`.** The dated code execution tool class paired with programmatic tool calling. Only the date suffix distinguishes its name from the entry above, so read the digits carefully.

**`ContainerParams`.** The object that attaches Agent Skills to a request. Its `Skills` property holds a list:

```csharp
new ContainerParams
{
    Skills = [new SkillParams { ... }]
}
```

It is used together with `CodeExecutionTool20260521`.

**`SkillParams`.** One element of the `Skills` list on `ContainerParams`.

**`client.Files.Download(fileId)`.** The first of two calls that retrieve the output an Agent Skill produced. It takes the file's id and returns a response. Files API types live in `Anthropic.Models.Files`.

**`ReadAsStream()`.** The second call, made on the response that `Download` returned.

**`ToolResultBlockParam`.** A non-beta type that programmatic tool calling relies on alongside `CodeExecutionTool20260120`.

**`ContentBlockParam`.** The third key type for programmatic tool calling, also non-beta.

Grouped by feature, an Agent Skills implementation touches `ContainerParams`, `SkillParams`, `CodeExecutionTool20260521` and the two download calls. A programmatic tool calling implementation touches `CodeExecutionTool20260120`, `ToolResultBlockParam` and `ContentBlockParam`.